**Can I run Claude Code web sessions on my own servers?**

Yes, on a Team or Enterprise plan. Claude Code 2.1.224 added self-hosted environments, which you start with this command:

```bash
claude self-hosted-runner
```

The command turns your own machines or containers into a place where sessions can run. It is not limited to the web: sessions from Claude Code web, mobile and desktop can all run there. The 2.1.224 changelog entry names Team and Enterprise as the plans for self-hosted environments, so check which plan you are on before setting up a machine or container.